Client code cannot listen for the moment when an agent's turn changes sandboxes, because self-hosted Claude Managed Agents sends no event for it. On Kubernetes and Docker Compose, a sandbox stops after about 1 hour even mid-turn, and the turn resumes in a new one. Expect the new sandbox to be up within about 6 minutes on Kubernetes or about 2 minutes on Docker Compose, as usual figures. This unannounced switch is how a turn gets past the 1-hour limit.